**Briefing for Slack administrators: Claude Tag in Slack Connect channels**

On October 14, 2026, Anthropic's Claude changelog published a beta entry titled "Claude Tag is now supported in Slack Connect channels." Slack Connect channels are the Slack channels that one organization shares with another organization. With this Claude Tag release, Claude can be allowed to answer in them.

**Status.** The feature was announced as a beta.

**Audience.** The changelog lists the entry for two account types, Team and Enterprise. Its surface is Slack, and it is filed under the department "IT and admins."

**Who can turn it on.** Two roles can let Claude answer in a Slack Connect channel: an Owner or a Claude Tag admin.

**Default.** The setting is off by default. Claude does not answer in a channel shared with another organization until an Owner or a Claude Tag admin allows it.

**Access bundles.** A Slack channel can have access bundles attached to it. According to the changelog, bundles that are attached to a channel keep applying once that channel becomes a Slack Connect channel. Sharing the channel with another organization therefore does not take them out of effect.

For an administrator on a Team or Enterprise account, two points describe a channel that has just become shared: answering in Slack Connect channels is something an Owner or Claude Tag admin must allow, and the access bundles already attached to the channel continue to apply.